The progression results from `find_standards_progression_from_standard` in the Learning Commons Knowledge Graph give the k12-check-for-understanding skill (anthropics/k12-teacher-skills) three things. Prerequisite understanding is what a student must already have; Claude keeps the specific prior standard codes because the teacher guide routes prerequisite-gap responses to a named one. The unique demand is what a student learns at this grade that they didn't know before and won't yet formalize later. The on-grade versus off-grade error line separates prerequisite gaps from on-grade confusions, and it is decided at this stage, not at write-up time.